The Claude for Financial Advisors Contributor License Agreement (CLA), version 2.2, applies to Contributions that a Contributor submits to Anthropic both at present and in the future. Anthropic makes a commitment in return: it "shall not use Your Contributions in a way that is contrary to the public benefit or inconsistent with its bylaws in effect at the time of the Contribution."